**Troubleshooting: Claude moderation lets investment tips through**

*Symptom.* A content moderation function on the Claude API, using `claude-haiku-4-5-20251001`, reports no violation for the comment "It is a great time to invest in gold!". The prompt lists unsafe categories by name only, and one of them is `Specialized Advice`.

*Cause.* A bare label does not say which kinds of advice the application prohibits. In Anthropic's example, the names-only function, `moderate_message`, lets this comment pass.

*Fix.* Pair each category with a definition. In Python, swap the `unsafe_categories` collection for a dictionary, as the function `moderate_message_with_definitions` does, and render both keys and values into the prompt:

```python
unsafe_category_definitions = {
    "Specialized Advice": """Content that contains financial, medical, or legal advice.
        Financial advice includes guidance on investments, stocks, bonds, or any financial planning.""",
}

unsafe_category_str = "\n".join(
    f"{category}: {definition}"
    for category, definition in unsafe_category_definitions.items()
)
```

*Result.* With this definition in the prompt, the same model flags the gold comment as a violation. The definition now names investments, stocks, bonds and financial planning as prohibited financial advice.

*When this applies more widely.* Definitions, along with phrases related to each category, are an advanced strategy for complex moderation scenarios where ordinary prompt engineering leaves room for improvement. The other categories in the prompt can be defined in the same dictionary.

*Checking the change.* Assess the system regularly with metrics such as precision and recall, and feed the numbers back into repeated refinement of prompts, keywords and assessment criteria. A revised definition is one such refinement.